Linked cloud accounts on Claude Platform, meaning cloud accounts that an organization has proved it administers, fit three situations. The first is using Claude through AWS, Google Cloud, or Microsoft Azure and wanting an Anthropic program to apply there. The second is beginning to use Claude in another account, project, or subscription that needs the same programs. The third is sending user profile IDs from Claude Models on Google Cloud (Google managed) or Amazon Bedrock.